**Tunnel OAuth configuration** has no edit step after setup. This Claude Enterprise setting holds the issuer, endpoints, and scopes for an MCP server's connector on an MCP tunnel, and all of them become permanent when the Owner clicks **Add**. The person who collects the values should check them before passing them on. The only fix for a wrong value is to remove the connector and add it again, and the removal forces every member to connect again.